"Treats the denominator as a count of parts rather than the size of each part" names what a student is actually doing, while "fragile understanding of denominators" only attaches a label. Reframing of this kind, specific and not euphemistic, is what asset-based language means in one of Anthropic's K-12 math skills. The words "weak," "fragile," "can't," "behind," "deficient," "low," "struggling" and "failing" are ruled out of both output files and all chat messages. The skill that sets this rule is `k12-check-for-understanding`.